Charging Claude API costs to the department that incurred them, while controlling who can access what, is done by giving each team a separate workspace on Claude Platform. Support staff can receive limited access for customer tools, data scientists can hold their own API keys, and engineers can get developer access. Organizations on Claude Platform on AWS or Claude Models on Google Cloud (Anthropic managed) should first review access there, since the API keys and workspace roles behind this team isolation pattern behave differently on those platforms.